**Q: Where does the legal-clinic plugin send students for the rules on counting days in Illinois and federal matters?**

The Illinois plausibility-bands file in Anthropic's Claude for Law School Clinics plugin, which lists typical deadline ranges, says computation-of-time rules apply to every entry. For Illinois courts it points to three places: 735 ILCS 5/1-109 for computation of time, Supreme Court Rule 12 for service-method extensions, and the local rules of the circuit court handling the matter. For federal courts it points to FRCP 6(a) and FRCP 6(d). These references, like every citation in `legal-clinic/references/plausibility-bands/IL.md`, are `[model knowledge — verify]` unless replaced with a connector-retrieved or supervisor-provided source.